**Q: A `/math-proof:siege` run lasts hours, so I figure `state.md` exists so that Claude can find its place if the conversation gets compacted. Right?**

Right. The math-proof plugin's `/math-proof:siege` skill calls `state.md`, in the run directory, Claude's only memory if the conversation is ever compacted, and tells Claude to reread `state.md` and `SKILL.md` when unsure where it is. Claude is to rewrite the file after every step with the protocol, settings, current phase, attempt counters and a growing one-line-per-step log. The log records each round's wave cap, plus each wave's worker type and the last TOTAL line from the bookkeeping script. The skill's example reads:

```
cap 10, math-proof-worker-deep ×9, answered 8, partial 1, no answer 0
```